**`default`, `manual`, `acceptEdits` and `plan` in Claude Code**

*default vs manual vs acceptEdits vs plan: differences?*

These are values of Claude Code's `permissions.defaultMode` setting, which picks the permission mode for new sessions.

- `"default"`: file reads inside your working directories, along with some other actions, run without a prompt.
- `"manual"`: another name for `"default"`, with identical behavior.
- `"acceptEdits"`: everything `"default"` permits, plus file edits and common filesystem commands like `mkdir` and `mv`, with no prompt.
- `"plan"`: Claude Code reads and plans.

If approving each file change is slowing you down, `"acceptEdits"` removes those prompts. If you want Claude Code to study the code and lay out an approach, use `"plan"`. Your `deny` permission rules block calls in all of these modes.